**I'm writing an on-call runbook. How do I sort Claude API "access denied" style failures so the right person gets paged?**

Sort by status, since the Claude API separates the three problems:

- **401 `authentication_error`:** the credential is bad, for example an API key that is malformed, revoked or expired.
- **402 `billing_error`:** there's an issue with billing or payment information. Check payment details in the Claude Console at https://platform.claude.com (in AWS Marketplace for Claude Platform on AWS).
- **403 `permission_error`:** the API key isn't permitted to use the specified resource. Check the organization's access and workspace settings in the Claude Console.

Add one exception to the 401 entry: a message beginning `CORS requests are not allowed for this Organization` concerns requests sent from a browser and isn't a credential problem.